# Timeline: Agent Execution and Bash Permissions Across Three Claude Code Releases

**2.1.229.** Workflow fan-outs, in which a workflow launches several sibling agents, were changed to stagger siblings that share the same prompt prefix. Agents that start later read the cached prefix instead of paying for it again. Setting an environment variable to zero disables the staggering:

```bash
CLAUDE_CODE_WORKFLOW_PREFIX_STAGGER_MS=0
```

**2.1.232.** Several changes arrived together.

- Forking of subagents became the default. A subagent declared with `subagent_type: "fork"` starts with the full conversation and the prompt cache, both inherited.
- Agent spawns other than teammates moved to the background by default in interactive sessions.
- `/code-review` at the high, xhigh and max effort levels began running in a background agent, as the other levels already did.
- `/feedback` and `/bug` began opening immediately when invoked while Claude is responding. Until then they waited for the turn to finish.
- Bash input redirections, written `< file`, became subject to the same permission checks as their argument spellings, on all platforms.

**2.1.233.** The input redirection check from 2.1.232 was reverted, along with that release's Bash permission change for Cygwin-style symlinks on Windows. The Claude Code changelog stated that "a narrower version will return in a later release".

Two of these entries concern the prompt cache. The 2.1.229 stagger lets sibling agents read a prefix that is already cached, and the 2.1.232 fork lets a subagent inherit the cache together with the conversation.